**Any visible words restart the count**

Either a bit of reply text or a progress update is enough for a Claude agent's step to count as having said something. An empty block of either type doesn't qualify. In Anthropic's Python reminder loop (beta, `thinking-display-updates-2026-08-18` with `display: "updates"`), such a step zeroes the tally of quiet steps and the tally of reminders sent, while a step with nothing to show adds one to the quiet tally. The variable recording the outcome is `spoke`:

```python
spoke = False
for block in response.content:
    match block.type:
        case "text" if block.text:
            spoke = True
        case "thinking" if block.thinking:
            spoke = True

if spoke:
    quiet_steps = reminders = 0
else:
    quiet_steps += 1
```